**Preparing a machine to run the Sentry fixer**

Before Sentry errors can be fixed with Anthropic's Claude Managed Agents example, the machine must meet two version floors: 22.9 for Node and 1.34 for the `ant` CLI, which installs with `brew install anthropics/tap/ant`. Add `jq`, plus Claude Code if you want the guided setup. For authentication with Anthropic there are two routes: a one-time `ant auth login`, or a platform.claude.com API key set as `ANTHROPIC_API_KEY` in the `.env` file. These are the tooling prerequisites of the sentry-autofix quickstart in anthropics/claude-quickstarts.